**Q: My mod schedules jobs with CronCreate. If someone interrupts Claude Code and walks away, do I have to reschedule everything that came due in the meantime?**

You don't have to do anything. After the user interrupts a turn in Claude Code, for example with Esc, a job that your mod scheduled with a tool such as CronCreate starts no turn if it comes due before the user's next input. What follows depends on the kind of job. A one-time job runs after that input, so it is only delayed. A recurring job loses that particular run but keeps its schedule. This handling of scheduled jobs after an interruption requires Claude Code v2.1.304 or later.